SEP-2596, the Model Context Protocol (MCP) feature lifecycle policy created 2026-04-17, names three precedents for tracking deprecation per feature rather than only per release. They are the Kubernetes deprecation policy, the Node.js deprecation cycle, and IETF practice such as RFC 8996, which deprecates TLS 1.0 and 1.1 within the TLS protocol family. Each of the three maintains feature-level deprecation rules alongside its release versioning.